`disable-model-invocation: true` is a frontmatter line that keeps a personal or project skill in Claude Code while stopping Claude from invoking it on its own. You still run the skill with `/skill-name`.

```yaml
---
name: deploy
description: Deploy the application to production
disable-model-invocation: true
---
```

When you don't want to edit the skill's file, set the skill to `"user-invocable-only"` in `skillOverrides` instead.